Keiko manages product for an online bookshop and wants the customer-facing agent to stop handling order questions during a warehouse move. Her engineer asks whether that switch is free to flip. In Anthropic's `anthropics/commerce-agents` reference code, it is not. `ShoppingAgentConfig`, defined in `shopping_agent/config.py`, has fields that are prompt bytes, meaning they render into the cached static system text or tool list. They are `domain_rules`, `domain_search_notes`, `enable_disclosures`, and four system switches: `enable_cart`, `enable_orders`, `enable_policies` and `enable_fulfillment`. According to the repository's commerce-prompt-caching skill, changing one of these is a redeploy, and the next request misses the cache. Keiko's team therefore changes `enable_orders` through a redeploy, and does the same when it turns the switch back on after the move.